**Decision guide: manual loop or tool runner for a Claude API agent**

An agent that uses tools on the Claude API has to repeat a cycle, and either your code or the SDK can drive it.

**With a manual loop,** you call the API and inspect `stop_reason`. Each time it is `"tool_use"`, you execute the requested tools, add the assistant's response and the results to `messages`, and send another request. This route exposes every step, which suits learning the protocol. Anthropic's "Build a tool-using agent" tutorial takes it first, going from a lone hardcoded call to an agent with multiple tools, parallel calls and error handling before it introduces the tool runner.

**With the tool runner,** an SDK abstraction under the beta namespace, you define tools as functions and pass them in. Conversation management, result formatting and error wrapping happen inside the SDK. In Python, `@beta_tool` derives the input schema from the function signature:

```python
import json
import anthropic
from anthropic import beta_tool

client = anthropic.Anthropic()

@beta_tool
def list_calendar_events(date: str) -> str:
    """List all calendar events on a given date.

    Args:
        date: Date in YYYY-MM-DD format.
    """
    return json.dumps(
        {"events": [{"title": "Existing meeting", "start": "14:00", "end": "15:00"}]}
    )

final_message = client.beta.messages.tool_runner(
    model="claude-opus-5-6",
    max_tokens=1024,
    tools=[list_calendar_events],
    messages=[{"role": "user", "content": "Check what I have on Monday, March 30, 2026."}],
).until_done()
```

Choose the runner when you want less code and a schema that sits beside the implementation. In the tutorial's calendar example, the runner version has roughly half the lines of the manual one. TypeScript developers call `client.beta.messages.toolRunner()`, and Go developers call `client.Beta.Messages.NewToolRunner()`.